A shift from simple documentation references to multi-step workflows was one of three trends Anthropic reported in an article dated January 22, 2026. The newer workflows coordinated data retrieval, complex calculations and formatted output across multiple tools. The other two trends were use alongside MCP, the agent connectivity standard, and authorship by people who are not developers. All three described the growing adoption of Agent Skills, and Anthropic said they shape its thinking about skill design and the tooling it builds for skill developers.